Three people at a nonprofit edit the same fundraising dashboard. On Monday the development director opens it and finds a chart that differs from what she presented on Friday. She wants to know who altered it and whether the old one can be recovered.

Tracked changes in Claude Data answer both questions. Claude Data is the generally available product formerly named Claude Dashboards, and tracked changes were among the features added in that release. Anthropic's Claude changelog says they show who edited what, so users can go back to an earlier version. The director can look at the tracked changes to see which colleague made the edit, talk it over with that person, and return to Friday's version if the edit was a mistake.